The assistant `content` in a Claude Messages API response that cites `search_result` blocks is a sequence of text blocks of two kinds. Blocks drawing on a search result carry a `citations` array, and connecting text such as a heading has no such field:

```json
[
  {"type": "text", "text": "\n\n**Available plans:** "},
  {
    "type": "text",
    "text": "Acme Dashboard is available on the Starter plan at $10 per user per month and the Enterprise plan with custom pricing.",
    "citations": [
      {
        "type": "search_result_location",
        "cited_text": "Acme Dashboard is available on the Starter plan at $10 per user per month and the Enterprise plan with custom pricing.",
        "source": "https://docs.company.com/pricing",
        "title": "Pricing Plans",
        "search_result_index": 1,
        "start_block_index": 0,
        "end_block_index": 1
      }
    ]
  }
]
```

This excerpt is a `claude-opus-5-6` example, and it requires `citations.enabled` to be `true` on the search results.